`workflow_run.status_idle` tells a Claude Managed Agents (beta) client that a workflow run went idle, meaning that it was paused. The session's budget is one example of where such a pause happens. The event includes `workflow_run_id` (Java `workflowRunId`, PHP `workflowRunID`, C# and Go `WorkflowRunID`) and is delivered on the session's stream when the agent has dynamic workflows turned on. It is not guaranteed for every pause: one that comes after an interrupt might not send it.